**Q: Two admins could fix the same memory within seconds of each other. Last write wins, and we just live with it?**

You don't have to. Claude Managed Agents memory stores (beta) support optimistic concurrency: attach a `content_sha256` precondition to the update, carrying the content hash from the copy you read. The update applies only if the stored content hash still matches that value. If the first admin's fix lands in between, the hashes differ and the second edit doesn't apply. On a mismatch, read the memory again and retry against the fresh state. In Python, with `mem` as the memory that was read:

```python
client.beta.memory_stores.memories.update(
    memory_id=mem.id,
    memory_store_id=store.id,
    content="CORRECTED: Always use 2-space indentation.",
    precondition={"type": "content_sha256", "content_sha256": mem.content_sha256},
)
```